**One data rule across a 44-skill plugin**

Anthropic's small-business plugin is a set of 44 skills for finance, sales, marketing, operations and hiring, published in the GitHub repository anthropics/knowledge-work-plugins. Its skills can draw on connectors, which link them to a business's own software. A shared file, `small-business/shared/personal-data.md`, sets how every skill treats the personal information those connectors return.

The file starts from an observation: connected payroll, HR, tax, ledger, payments and support systems return more about a person than any deliverable needs. Its rule is identical in every skill: "use a field to do the work, never reproduce it."

For a fixed list of sensitive fields, such as Social Security numbers and full card numbers, "never" covers every output. The file names chat, an HTML artifact, a Notion or Canva page, a spreadsheet, a CRM note, a draft email and a log line.

These fields do turn up in tool results. According to the file, employee payloads from Gusto and QuickBooks Payroll carry dates of birth, SSN flags and home addresses, and a vendor or card record carries the full number. Such a field is to be read for the step that needs it and then dropped. It is not copied into working notes, not echoed back to confirm, and not left in a rendered page.

Seven skills are governed first: `payroll-prep`, `plan-payroll`, `hiring-screener`, `tax-season-organizer`, `ap-processor`, `ticket-deflector` and `month-end-prep`. Every other skill in the plugin applies the same rules the moment a connector returns one of the listed fields.